A few of the translation requests that Yusuf sent to Claude in bulk came back without translations. He printed the `error` field of one such result, expecting the details, and found a wrapper with another object inside it.

That nesting is how the Claude API reports a failed request in Message Batch results. The line's `result` is a `BetaMessageBatchErroredResult`, whose `type` is `"errored"`. Its `error` field is a `BetaErrorResponse` with three parts: `type`, which is `"error"`; a second `error` field holding the `BetaErrorObject` for the specific failure; and `request_id`, which is a string or null. Yusuf's logging has to go two levels down and tolerate a null ID. In plain Python, where `item` is one parsed line of the `.jsonl` file:

```python
result = item["result"]
if result["type"] == "errored":
    response = result["error"]
    print(item["custom_id"], response["error"], response["request_id"])
```